**When the latest conversation is not the one you want**

Running several Claude Code conversations with `claude -p` raises a problem: a follow-up meant for an older conversation cannot get there with `--continue`, which picks the most recent one only. The fix is to record the session ID of each conversation you plan to return to. With the ID saved, you address that conversation directly by passing it to the `--resume` flag.